A reply can be well written and still miss the issue that the customer actually brought up. To catch this in a support chatbot built on Claude, rate every response within a set of conversations on how closely it deals with that customer's particular question. When the volume is large, have a language model do the rating, an approach known as LLM-based grading. Anthropic suggests 90 percent or better on the resulting score, which is named response relevance.